**The batch that seems to have vanished**

A publisher's developer builds a tool that summarizes back-catalog books with the Claude API. On Monday she uploads manuscripts and submits a batch from the editorial team's setup. On Tuesday a colleague looks for them from the marketing team's setup, finds nothing, and suspects the upload failed.

Workspaces explain the symptom. A Claude Console organization, the kind used for building with the Claude API, has a default workspace and can have others, such as one per team. Each request to Claude runs in one workspace, and the files and batches that the request creates stay in that workspace.

Her requests ran in the editorial workspace, so the manuscripts and the batch are there. The colleague should look in that workspace. For future jobs, the pair should decide first where the results need to live and run the creating requests in that workspace.